After creating an empty S3 bucket by hand, a developer on a veterinary appointment assistant wonders whether Anthropic can start writing her Claude workspace's safety data there. The bucket alone isn't enough.

What she wants is customer-owned storage, part of Enterprise Frontier Safeguards (EFS, in beta) on Claude Platform, which keeps a workspace's Sealed Safety Data in a bucket in her own cloud account. On Amazon S3, the AWS account needs three things: the bucket, a KMS key, and the IAM roles that give Anthropic access.

With CloudFormation or Terraform, a single setup file creates all three. An Organization Admin gets it from the **Create in AWS** step of the Claude Console's **Connect storage** dialog. If she prefers her own tooling, she builds the bucket, the key and the roles one by one, matching what the file defines.